**Extended thinking (deprecated) versus adaptive thinking around tool calls**

Extended thinking, a deprecated thinking type in the Claude API, always produces reasoning ahead of the first call in a tool loop. After a tool result it produces reasoning only with a beta. Adaptive thinking behaves conditionally at both points: it shows up before the first call when the request calls for it, and after a tool result when that result calls for it. The after-result behavior holds on every model that has adaptive thinking.